When Claude Code reports a 403 API error saying `Your IP address isn't in this organization's allowed range.` to a member of a Claude Enterprise organization, the member is connecting from a network that the organization hasn't listed. Access returns once they connect through a listed network. The block comes from the organization's IP allowlist, a beta feature that applies to Claude Code sessions signed in with a Claude account.